# How to prepare a self-hosted Managed Agents worker on Claude Platform on AWS

Claude Platform on AWS supports both environment types of Claude Managed Agents (beta): `cloud`, where Anthropic runs the tool container, and `self_hosted`, where a worker process of yours claims work and runs the tools. These steps cover the self-hosted case.

**1. Pick an AWS credential.** The worker authenticates in one of two ways: AWS IAM with SigV4 request signing, or an API key generated in the AWS Console. Skip the environment key that the Console's "Generate environment key" action produces, since the AWS endpoint does not work with it.

**2. Attach the policy.** Add the `AnthropicSelfHostedEnvironmentAccess` managed policy to the principal that the worker runs as.

**3. Harden the container.** Anthropic takes care of lifecycle, hardening and networking only for `cloud` environments. For your own sandbox, use a non-root user, a read-only root filesystem and dropped capabilities. Set your VPC and firewall rules deliberately, because they determine what the sandbox can reach.

**4. Arrange the skills download.** A `cloud` environment downloads an agent's skills with no action from you. In a self-hosted sandbox, the SDK's `EnvironmentWorker` or `AgentToolContext` performs the fetch and places the skills in `{workdir}/skills/`. It needs a `client` and a `session_id` to do so.

**5. Leave memory stores off these sessions.** On Claude Platform on AWS, a session on a self-hosted environment cannot have a memory store attached, and the attempt is rejected at session create. When an agent on this platform needs a memory store, run its sessions in a `cloud` environment, which attaches stores as usual.